In the Java SDK for the Claude API, `ThinkingConfigDisabled` asks the model to answer with thinking turned off, and acceptance varies by model. Claude Opus 5 allows it when the request's effort level is `LOW`, `MEDIUM` or `HIGH`, and responds with a 400 when effort is `XHIGH` or `MAX`. Claude Opus 5.6, Claude Sonnet 5.6 and Claude Opus 5.5 never allow it: thinking is always on for them, so the 400 arrives at all effort levels. Effort here is the `OutputConfig.Effort` value passed through `.outputConfig(...)`.